**Miro connector: summarizing and searching boards**

The Miro connector for Claude has a use case called "Summarize and search boards". A user drops a Miro board URL into Claude, and Claude pulls out the themes, decisions and open questions on that board. Retros (retrospectives), planning sessions and strategy maps are the kinds of board named for this. The connector also supports search across every board that the user has access to.